**Keeping filesystem settings and auto memory out of a tenant's session**

Two separate switches are needed to stop both settings and auto memory from loading in a container that serves several tenants through the Claude Agent SDK. User, project and local settings are skipped by an empty list: `settingSources: []` in TypeScript, `setting_sources=[]` in Python. The auto memory directory, `~/.claude/projects/<project>/memory/`, still reaches the system prompt after that. Turning it off takes the environment variable `CLAUDE_CODE_DISABLE_AUTO_MEMORY`, set to `1` in `env`. These TypeScript options apply both:

```typescript
const options = {
  settingSources: [],
  env: {
    ...process.env,
    CLAUDE_CODE_DISABLE_AUTO_MEMORY: "1",
  },
};
```